**`apiKeySource` (TypeScript Agent SDK)**

`apiKeySource` is a field of type `ApiKeySource` on the `SDKSystemMessage` init message in the TypeScript Agent SDK. It states the origin of the API key used for the session's requests. Claude Code sets it to one of four values:

| Value | Key in use |
| - | - |
| `ANTHROPIC_API_KEY` | The key in that environment variable |
| `apiKeyHelper` | The key your `apiKeyHelper` command returned |
| `/login managed key` | The key Claude Code stored when you logged in with a Claude Console account |
| `none` | No API key; the session authenticates another way |